**`data` and `next_page` in the Get Connector Usage response**

The response of Get Connector Usage (`GET /v1/organizations/analytics/connectors`), a beta Claude API endpoint for Claude Enterprise organizations using a `read:analytics` key, has two top-level fields. `data` is an array of `BetaAnalyticsConnectorActivity` rows. `next_page` is a string or null: an opaque cursor for the next page, or null if no more results exist. With its rows omitted, the response has this shape:

```json
{
  "data": [],
  "next_page": "next_page"
}
```